**I just want to try the commands. Is it true I can skip the part of the employment-legal setup about my positions?**

Yes, that step is optional. Part 2 of the cold-start interview in the employment-legal plugin (Anthropic's claude-for-legal repository) covers review triggers, and it opens by offering to build your positions, which takes about 3-4 minutes. According to the skill, doing so makes the review skills, namely hiring-review, termination-review and policy-drafting, much better, because they then know your stance and your fallbacks in place of generic ones. If you skip it, those skills use defaults and tell you when they reach a position you haven't set.